**Q: Longtime vim user here. Does Claude Code's vim mode have visual selection? And why doesn't Esc bring my queued message back anymore?**

Visual selection arrived in Claude Code 2.1.118 (April 23, 2026). It added visual mode on `v` and visual-line mode on `V`, with selection, operators, and visual feedback.

The Esc behavior changed in 2.1.119, released the same day. Previously, pressing Esc in INSERT mode pulled a queued message back into the input. Version 2.1.119 stopped that, so leaving INSERT with Esc no longer disturbs the queued message. When you want to interrupt, press Esc again.